"Is anything wrong with this test?" was the whole review prompt a fitness-app developer sent with each of 800 eval cases for his Claude API workout planner. The free-form replies could not be counted. A per-case auditor prompt, run as one isolated model call per case, asks seven fixed yes/no questions and wants a one-line reason for each yes:

- `ambiguous`: two careful experts could reasonably disagree on the correct answer.
- `gold_suspect`: the reference answer looks wrong, incomplete or arguable.
- `answerable_from_memory`: a well-read model could answer without doing the intended work.
- `grader_too_strict`: the grader would reject clearly correct answers.
- `grader_too_lenient`: the grader would accept clearly wrong answers.
- `trivially_cheatable`: a shortcut satisfies the grader without solving the task.
- `other`: anything else makes the case's result misleading.

The auditor receives the prompt, reference answer and grader description, and it flags only when reasonably confident.